**Stop these suggestions** is an option inside the channel-suggestion direct messages that Claude Tag sends in Slack. About once a week, Claude messages the person who connected the workspace and suggests public channels to add it to. Selecting **Stop these suggestions** in any one of those messages ends them.